Short name or full path? Dmitri, who builds a subtitle-drafting tool for film distributors, has only his key's short name written down and needs to tell Anthropic which key to use.

Enterprise Frontier Safeguards (EFS), the beta (Preview on Google Cloud) that stores retained Claude prompts and responses in a platform's own bucket, identifies an optional Cloud KMS key by its full resource path. `provider_config` holds `"type": "gcp"` and a `key_name` that spells out the project, location, key ring and key, and a `display_name` labels it. Dmitri registers the key after granting the EFS key service access to it, and he is signed in with admin access because a Console Admin API key can't save keys. In the Python SDK:

```python
client = anthropic.Anthropic()

external_key = client.organization.external_keys.create(
    display_name="efs-google-cloud-us",
    provider_config={
        "type": "gcp",
        "key_name": "projects/KEY_PROJECT_ID/locations/LOCATION/keyRings/KEY_RING/cryptoKeys/KEY",
    },
)

print(external_key.id)
```

He saves the printed ID, which starts with `ekey_`.